A musician wants to set up a handheld maker kit from an older laptop she mainly uses for recording. She has never installed version control software and wonders if that will stop her.

It will not. The cwc-makers plugin for Claude Code, which onboards the M5Stack Cardputer-Adv in the Code-with-Claude Makers Cardputer kit, treats git as optional. Its `/maker-setup` command normally clones the `moremas/build-with-claude` repository, and if git is missing it falls back to a curl+tar download.

What she does need is Python 3.10+ on the host machine, the computer the Cardputer-Adv plugs into over USB-C. So her preparation is to confirm that her laptop has Python 3.10 or newer. With that in place, she connects the device and types `/maker-setup`.